The Default Workspace is one of two existing Claude Platform workspace types where Enterprise Frontier Safeguards (EFS) can't be turned on. The other is a workspace on Legacy zero data retention (Legacy ZDR), and in that case you create a new workspace. A workspace linked to one customer is a third special case, with its own rules for linked workspaces. In every other existing workspace, a company offering EFS to its customers can turn it on.